Teachers using a lesson-plan builder report that short plans save correctly while semester-long ones fail. In the logs, the streamed arguments for the save tool end in the middle of a sentence about week nine, with no closing quote or bracket.

This pattern points to the output limit. A streamed response from the Claude Messages API can stop at `max_tokens` midway through a tool parameter, which leaves the tool input incomplete. The accumulated `partial_json` fragments then form only part of a JSON object.

The application should check the response's stop reason, the value that says why generation ended. When it is `max_tokens`, the developer decides between two paths: retry the request with a higher `max_tokens`, or repair the partial input. The parse stays guarded as well, because fine-grained tool streaming (`eager_input_streaming: true`) can also deliver invalid JSON that the server never validated.